To verify a business rather than a person, one plugin in the Claude marketplace says it works with three things: registry lookups, beneficial owners and officer data. Claude gets access to them through the plugin's Model Context Protocol (MCP) server. The claim comes from the marketplace listing for Didit and describes the Didit MCP server.